**Forum answer: "Do I have to tell the Claude API when I abort an async tool call?"**

> My worker gets shut down nightly, sometimes with an async tool call still running. The API has never complained. Is cleanup optional?

As far as the API is concerned, yes: it never requires an async call to end. In practice you should close it. Your saved `messages` still show `running` as that call's latest result, and when you send the conversation again, Claude might sit waiting for a result that nobody will deliver. The exception is a call whose real outcome you can still send; in that case send the outcome.

Otherwise your shutdown path has two separate duties. Stop the work in your own code, and record a `failed` result in `messages`. Doing the second doesn't accomplish the first, because a `failed` result only tells Claude that the call has ended.

Build the `content` in three parts: what identifies the work (a job ID, for example), any output you haven't sent yet, and this closing text last:

```json
{
  "type": "tool_result",
  "tool_use_id": "toolu_01",
  "content": "Job 31: indexed 800 more files. This tool call was stopped before it finished. Its outcome is unknown.",
  "status": "failed"
}
```

You don't need to squeeze in an API request before the process exits. Since you have stopped work on the conversation, writing the result to your stored `messages` is enough, and it takes effect the next time you send that conversation. The same steps apply when a user cancels. If you ever end a single call while the conversation carries on, put the `failed` result in your next request.